**Q: I figured SEO and content were one report type in the performance-report skill of Anthropic's Marketing plugin, with the same metrics. True?**

They are separate, with different metric lists. In the skill, from the knowledge-work-plugins repository, SEO/organic is a kind of channel report. It lists organic sessions, movement in keyword rankings, pages indexed, backlinks acquired and top-performing pages. Content performance is its own report type, about how content pieces are performing. Its metrics are pageviews and unique visitors, time on page, bounce rate, social shares, conversions attributed to content, and top and bottom performers. Bottom performers are named only on the content list.